When an evaluation question about an MCP server could be answered with either a person's name or an opaque ID, the name is usually the better choice. A file name, a URL, a datetime, a message string, a true/false value or a letter from a/b/c/d is similarly preferred. IDs are not banned, yet they should be the exception, since the vast majority of answers are meant to be readable by a human. This preference comes from the MCP Server Evaluation Guide in the mcp-builder skill of the anthropics/skills repository on GitHub.